Some contracts are left unfinished by the direct sweep, the toolless extraction pass that `sweep.mjs` runs in the Contract Reasoning skill. Those documents are passed on to reader agents, which rescue what the sweep couldn't complete. In Anthropic's Claude for Healthcare plugin, which is provided as experimental, the mechanism that sends them to the readers is called the coverage gap check.